To let a Claude Code conversation on a native 1M model, such as Sonnet 5 or a Fable model, grow to about 967K tokens before it is compacted, set the auto-compact window to the full 1M. When you do this on your own machine, the choice persists for future sessions on the same model version. The command to run inside the session is `/autocompact 1M`.